**Reading one retirement entry closely: September 4, 2024**

Each Claude model retirement that Anthropic announces has four parts: a notice date, a retirement date, the affected model IDs and a recommended replacement. The entry for Claude 1 and Claude Instant shows all four.

*Notice.* Anthropic told developers using these models on September 4, 2024, that the models would be retired.

*Retirement.* The models were retired on November 6, 2024, roughly two months after the notice. A retired model is no longer available, and requests to it fail. On the Claude API, the Messages API answers with a 404 `not_found_error`.

*Affected IDs and replacement.* Seven IDs shared that date, and they share one replacement:

| Family | Retired IDs | Recommended replacement |
| --- | --- | --- |
| Claude 1 | `claude-1.0`, `claude-1.1`, `claude-1.2`, `claude-1.3` | `claude-haiku-4-5-20251001` |
| Claude Instant | `claude-instant-1.0`, `claude-instant-1.1`, `claude-instant-1.2` | `claude-haiku-4-5-20251001` |

The families differ in size: Claude 1 had four retired IDs, ending at `claude-1.3`, and Claude Instant had three, ending at `claude-instant-1.2`. The family makes no difference to the migration target.

Dates that Anthropic publishes apply to the platforms it operates, including the Claude API. Partner-operated platforms, namely Amazon Bedrock and Claude Models on Google Cloud (Google managed), set their own retirement schedules.

A model ID is not the only part of a request that can become outdated. Anthropic also deprecates request parameters from time to time, when a parameter no longer applies to current models. `temperature`, `top_p` and `top_k` are examples, so a request written for Claude 1 should have its parameters checked along with its model ID.